Kwame inherited a logistics codebase and is worried about one directory of route-calculation code. He has no pending edits there and no pull request. He simply wants that part of the tree looked over, and he has heard that Claude Code has a lighter review and a deeper one.

The two commands accept different targets. `/code-review`, the local review, can be pointed at a working diff, a pull request, a branch, or a path. `/code-review ultra`, which starts ultrareview (a research preview multi-agent review in a cloud sandbox), targets either a working diff or a pull request.

Since Kwame's target is a path, `/code-review` is the command that fits. Later, once he has made changes or opened a pull request, both commands can review them, and `/code-review ultra` becomes an option for that work.